# Questions about headers helper scripts in Claude Desktop on 3P

A headers helper is the executable that a `managedMcpServers` entry names in `headersHelper`. It prints the HTTP headers for that MCP server as a JSON object.

**How often does the script run?**
Its headers are reused for `headersHelperTtlSec` seconds, 300 by default. During a session the app re-runs it ahead of expiry, by the number of seconds in `headersHelperRefreshBufferSec`, which defaults to 60. A script that typically takes 70 seconds needs a buffer above 70, since the buffer should be larger than the usual runtime.

**Can several servers share one script?**
Yes. The helper normally runs with `CLAUDE_CODE_MCP_SERVER_NAME` holding the `name` of the entry that invoked it. Wrap the variable in double quotes, test it against the names the script expects, and keep it out of any other command.

**Can Windows and macOS use different scripts?**
A remote or web search entry can repeat `headersHelper` and `headersHelperArgs` under `platformOverrides`, the object of per-operating-system replacements. Set `headersHelper` there only if the entry also sets it, and remember that older app versions ignore the overrides. A local (`stdio`) entry has a different list: `command`, `args`, `env`, `envHelper` and `envHelperArgs`.

```json
"headersHelper": "C:\\Acme\\mcp-headers.exe",
"platformOverrides": {
  "darwin": { "headersHelper": "/opt/acme/mcp-headers" }
}
```

**Why are users asked to approve the helper?**
A `headersHelper` or `headersHelperArgs` value from a bootstrap server waits for the user's approval, unless machine-scoped device management set that server's address. The `trustBootstrapDelivery` key overrides this default. No approval is involved when the value comes from the Enterprise Admin Console, an MDM profile or the local configuration file.